**Getting an enrollment URL or an action URL for a user profile**

Two kinds of URL can be created for a user profile, each through a POST under /v1/user_profiles/{user_profile_id}. An enrollment URL uses the singular path segment /enrollment_url and arrives as `BetaUserProfileEnrollmentURL`. An action URL uses the plural /action_urls and arrives as `BetaUserProfileActionURL`. The Anthropic TypeScript SDK exposes these in beta as `client.beta.userProfiles.createEnrollmentURL` and `client.beta.userProfiles.actionURLs.create`, called on the SDK client `client` with the profile's ID and request parameters (`params`).

```ts
// POST /v1/user_profiles/{user_profile_id}/enrollment_url
client.beta.userProfiles.createEnrollmentURL(userProfileID, { ...params });
// POST /v1/user_profiles/{user_profile_id}/action_urls
client.beta.userProfiles.actionURLs.create(userProfileID, { ...params });
```